**Q: I'm writing a check that treats a `warn` scan result on a plugin as harmless, since it isn't a failure. Is that a fair reading?**

It isn't safe to assume that. A `warn` can mean a `fail` that was allowed in claude.ai, so look at it before treating it as minor.

In the Claude Plugins API (Claude Enterprise organizations only), the Plugin object returned by Create Plugin (`POST /v1/organizations/plugins`) has a `content_scan` field describing the content scan of the served version. The whole field is null when that version has not been scanned. Its verdict, `assessment`, is one of `pass`, `warn`, `fail` or `unknown`, and it is set only when the scan's `status` is `completed`. Your check should handle a null `content_scan`, then read `status`, and only then use `assessment`.